A pricing analyst who tracks matter budgets wants to know exactly which budget tools she could reach through Claude. The Litera connector for Claude has ten Foundation Scoping tools, all prefixed `foundation_scoping__`:

```
foundation_scoping__budget_search
foundation_scoping__budget_get_summary
foundation_scoping__budget_get_details
foundation_scoping__budget_get_categories
foundation_scoping__budget_get_progress
foundation_scoping__budget_get_total_realised_value
foundation_scoping__budget_get_warnings
foundation_scoping__client_search
foundation_scoping__matter_search
foundation_scoping__get_nomenclatures
```

Seven of them begin with `budget_` after the prefix, and the other three are `client_search`, `matter_search`, and `get_nomenclatures`. Litera describes Foundation Scoping as a way to find budgets, review summaries, details, categories, and spend against budget, and look up clients, matters, and scoping codes. Her firm needs the matching Litera Foundation product for these tools, and her results are limited to what she is authorized to see.